**Q: I've got a whole unit to adapt, and I'm tired of re-uploading pages and retyping my reading-level rules for every new chat. Is there a better setup?**

Use a project in Claude. Outside a project, each new conversation needs the files uploaded and the rules restated. Inside one, you write the standards and version rules once into the project instructions, and the unit's source pages stay in the project's files. After that, a short prompt produces the full set of files for any page in the unit:

```
Build the deck, three reading handouts, and exit ticket for tectonics-textbook-p218-219.jpg. Use the standards and version rules in project instructions.
```

Change the file name and the same prompt works for each remaining page.